**My model has a million tokens of context, so why did Claude Code just tell me it's going to compact near 400k? Is something broken?**

Nothing is broken. You likely saw this notice:

```text
This session is on auto, which now autocompacts near 400k tokens instead of 1m to lower the cost of long sessions. To opt out, run /autocompact 1m.
```

It means your session is on `auto`, the default auto-compact window that Anthropic tunes per model. On current native 1M models (the Fable models, Sonnet 5 and later, Haiku 5.5, and Opus 4.7 and later), `auto` is 400K. The reason is cost: when compaction runs sooner, your later requests are smaller, so long sessions use fewer tokens. `auto` is the recommended setting. To use the whole window instead, run `/autocompact 1M`.